**Q: A while back I capped our organization's spending on our Claude Team plan. We're about to migrate to Enterprise. Does that cap matter, or does it just slow people down when we hit it?**

It matters, and the effect is a lockout rather than a slowdown. When the org-level spend limit is reached, every user in the organization loses access to Claude right away. Access returns only when someone raises the limit or when the new month starts. For that reason, an organization that set a spend limit on its Team plan should consider raising it before the Enterprise go-live date so that members aren't locked out.